**Q: I'm new to Anthropic's Small Business plugin. When it asks how I want my proposals and job posts delivered, what can I pick from?**

The plugin asks a multiple-choice question with six options and saves the answer on the `Output preference` line of its `## Business context` block. Each option maps to one stored value:

- `visual artifacts`: a styled page, delivered as an HTML artifact
- `docx`: Word documents
- `md`: plain markdown or text files
- `notion`: Notion pages
- `canva`: Canva Docs
- `best for skill`: the option worded "whichever fits the moment"

The HTML artifact is the default. The last option leaves the format to a judgment call per document, and the plugin treats it the same as having no preference.